Imagine a security firm that has been approved for Anthropic's Cyber Verification Program and reaches Claude through a gateway. The approval is the firm's own, and the gateway does not hold it. Since the firm uses an Anthropic program through the gateway's platform, the gateway has to attribute the firm's Claude API requests to it separately. The required mechanism on Claude Platform is a user profile for that end customer.